Fresh snow sends thousands of skiers to a resort's trip-planning chatbot at once, and the Claude API begins returning overload errors. The developer had listed backup models on every `claude-opus-5-6` request and expected one of them to take over.

That list belongs to server-side fallback, a beta (header `server-side-fallback-2026-07-01`) on the Claude API and on Claude Models on Google Cloud (Anthropic managed), in which the API retries a refused request on another model. Exactly one event starts it: a safety classifier refusing the request. Heavy load is a different kind of failure. When a request carrying `fallbacks` ends in an overload error or a rate limit error, no backup model is tried because of it. The chatbot needs its own retry handling for those two errors, alongside the `fallbacks` field that covers refusals.